**Thin information produces guesses**

A question about the particular research papers of a little-known researcher gives an AI assistant too little to work from. Assistants such as Anthropic's Claude are built by reading vast quantities of internet text and learning to predict the words or ideas that usually follow. Where a subject is obscure, that material runs short, so the assistant offers a guess in an attempt to help. Some of those guesses are incorrect, which is one way that the errors known as hallucinations arise.